"Do we need our own backoff code?" asks a new hire on a voice-ordering system for a pizza chain, after spotting occasional short pauses in the logs that never turned into failures. The system calls Claude Opus 5.5 with `speed: "fast"`, the setting for fast mode's higher output tokens per second. Those pauses are the Anthropic SDK at work.

When a fast request gets a `429` error, the SDK retries it automatically, up to two times by default. Ahead of each retry it waits for the delay given in the `retry-after` response header. Fast mode rate limits use continuous token replenishment, so that delay is typically short, and the request succeeds once capacity is available. Custom backoff is unnecessary for these brief limits. A team that wants a different number of attempts changes the retry setting, named `max_retries` in the Python SDK.